**We use the advisor tool and log the advice text it returns. We're going from Claude Opus 4.7 to Claude Opus 5.6. Anything to watch for?**

Two things need attention with the advisor tool, which is in beta. The first is the model you name as the advisor. A Messages API request to Claude Opus 5.6 must use a supported one, or it can return a 400 error. The API rejects Sonnet models, Haiku models, and any Opus model older than Claude Opus 5.

The second is your logging. All advisors supported with Claude Opus 5.6 return their advice in encrypted form, so code that reads the advice text has to be updated. This affects migrations from Claude Opus 4.8, Claude Opus 4.7, Claude Opus 4.6, and Claude Sonnet 5.